An OpenTelemetry tracer provider, once your application registers it, is the condition under which the Anthropic PHP SDK emits trace data. With a provider registered, every request the SDK sends gets a span, which is OpenTelemetry's record of one operation within a trace. Registering the provider is the application's job. The resulting spans can then be forwarded to your observability platform.